**Unreal wrapper versus core Meeting SDK: a comparison**

Anthropic's knowledge-work-plugins repository on GitHub contains a partner-built Zoom plugin for Claude, and that plugin's Meeting SDK skill has an architecture page for Unreal. The page names one key concept for a Zoom Meeting SDK integration in Unreal: always keep wrapper behavior and core SDK behavior separate. The two differ in role, in the kind of behavior they show, and in the signals they produce.

| | Unreal wrapper | Core Meeting SDK |
|---|---|---|
| Role in the layer model | Method adaptation for Blueprint/C++ | Native behavior baseline |
| Kind of behavior | Unreal-specific | Native reference semantics |
| Signal it produces | Wrapper events | Native callbacks |

These are two of the four layers that the Zoom plugin lists for an Unreal integration. The remaining two are the Unreal game/app layer, which holds the C++ and Blueprint graphs, and a backend signature/token service. The wrapper's method adaptation is aimed at Blueprint and C++, the same two forms that make up the game/app layer.

Wrapper events and native callbacks are likewise two of four signals in the plugin's reference flow, where every stage has a signal of its own. The other two belong to the outer stages. Player actions feed Unreal Gameplay/UI, and Zoom services produce meeting state.

When a developer describes how an Unreal integration behaves, the plugin's rule places each behavior on one side of the table. Behavior that is specific to Unreal belongs to the wrapper, and behavior that follows native reference semantics belongs to the core Meeting SDK.